Only the SSO login flow calls for the AWS CLI, and only SigV4 request signing calls for AWS credentials, which may come from an attached IAM role, from `~/.aws/credentials`, or from the environment. Every setup also needs an active AWS Marketplace subscription, a workspace and its ID in the Anthropic organization linked to the AWS account, and one means of access: a workspace-scoped API key or an IAM principal that is allowed to invoke the Anthropic service. With these in place, Claude Code can be configured for Claude Platform on AWS.